The MCPJam connector, a Claude marketplace listing for testing MCP (Model Context Protocol) servers in MCPJam projects, includes tools for evaluation suites and evaluation cases. Two of them concern suites and three concern cases:

```
create_eval_suite
delete_eval_suite
create_eval_case
create_eval_cases
delete_eval_case
```

The singular `create_eval_case` and the plural `create_eval_cases` are listed as separate tools. Using the connector requires an MCPJam account and access to a project.